A startup founder building her first issue-tracker agent sees mentions marked as failed almost immediately, even though her server goes on to start the work.

The likely cause is Linear's 10-second acknowledgement rule. A bridge to Linear's Agent Platform must post some `agentActivity` within 10 seconds of receiving the `AgentSessionEvent`, or Linear marks the session failed. The activity can be minimal, and a thought is enough:

```
{type: "thought"}
```

Order matters. The skill.md of the Linear × Claude Managed Agents bridge quickstart (`managed-agents/linear` in anthropics/claude-quickstarts) says to post that activity before creating the Managed Agents session. The actual answer comes later, after Anthropic's `session.status_idled` webhook tells the bridge the session has gone idle.